**My script looks up service account memberships with the Claude API, and I treat archived workspaces and archived service accounts as the same "not found" case. Do both come back as 404?**

They don't. On Get Service Account Workspace Member (`GET /v1/organizations/workspaces/{workspace_id}/service_accounts/{service_account_id}`), the status code depends on which thing is archived:

- An archived workspace makes the request return 400.
- An archived service account makes the request return 404.

A script that only watches for 404 will therefore miss the archived-workspace case, so handle 400 as well. When a membership lookup fails with 400, check whether the workspace has been archived; when it fails with 404, check whether the service account has been. The endpoint requires an OAuth access token with the `org:admin` scope and does not accept Admin API keys.